Availability comes with conditions for an application that wants to choose when its Claude API conversations are summarized. According to Anthropic's September 14, 2026 announcement, the capability is in beta, it works on select models on the Claude API, and it is used with a specific header. The capability is on-demand compaction, and the header is `compact-2026-09-04`.